**Separate beta flag for self-hosted memory?**

Question: I'm wiring up Claude Managed Agents with a worker on our own Linux box and attaching memory stores. Cloud versus self-hosted, memory versus no memory: is there a special opt-in value for this combination?

Answer: The required beta header is the Managed Agents one:

```
managed-agents-2026-04-01
```

Memory stores in self-hosted sandboxes are a beta feature of the Claude API, and beta headers are how you reach features before they become part of the standard API. Include that value on requests that use the feature. You attach the stores the same way as for cloud sessions, by listing them in `resources` when you create the session, with at most 8 memory stores per session.